**Q: What does the grader's output look like in the Claude Cookbook RAG end-to-end eval? I want to parse it.**

In the Claude Cookbook's retrieval augmented generation guide, published July 2, 2024, the recorded run used Claude 3.5 Sonnet as the judge model. For each question, it compared the Generated Answer from the RAG pipeline with the Correct Answer from the evaluation set. Its reply was wrapped in `<content>` tags, with an `<explanation>` first and the verdict after it:

```
<content>
<explanation>The Generated Answer is correct. ...</explanation>
<is_correct>true</is_correct>
</content>
```

A failed answer carried `<is_correct>false</is_correct>` instead. To score a run, read the value inside `<is_correct>`; the explanation shows the reasoning behind the verdict.